# Review of a draft Claude Code key cheat sheet

A teammate drafted these notes for two terminal views in Claude Code: the diff dialog, which `/diff` opens in the classic renderer, and the overlay that shows the answer to a `/btw` side question.

```
1. Enter opens things in both views
2. Esc always closes the view
3. Copy a /btw answer: drag with the mouse
4. Follow up on /btw: type in the overlay
5. Left: harmless in the overlay
```

**Line 1 is half right.** In the diff dialog, Up and Down select a file and Enter opens its diff, which scrolls with Up and Down or PageUp and PageDown. Tab moves to the `source` picker, where Up, Down and Enter choose `Current` or a turn view. In the `/btw` overlay, Enter dismisses the answer, as do `Space` and `Escape`.

**Line 2 skips a level.** Inside a file's diff, Esc returns to the list. It closes the dialog only from the list.

**Line 3 should say `c`.** That key copies raw Markdown, whereas the mouse captures hard-wrapped terminal output. Add `Up`/`Down` for scrolling and `x` for clearing earlier exchanges.

**Line 4 is wrong.** The overlay gives a single response. Ask another `/btw`, or, in local sessions only, press `f` to fork the parent conversation plus this question and answer into a background subagent with full tool access. You stay in the session, and the fork appears in the panel below the prompt.

**Line 5 needs an exception.** In an attached background session, `Left` detaches to agent view. The question keeps running, and the overlay reopens with it or its answer on the next attach. Before v2.1.257, `Left` didn't detach there.